**Proxy variables are set on the host, yet the Claude Desktop session lacks them**

You set proxy or CA certificate variables on your Linux remote machine, and a Claude Desktop SSH session still fails to connect to the API or to verify the connection's certificate. Check where you defined them. Desktop's SSH sessions can begin without the values from `~/.zshrc`, `~/.zprofile`, `~/.bash_profile`, `~/.profile` or `/etc/profile`. The place for those variables is the remote machine's `~/.claude/settings.json`.